A car salesperson has a long list of shoppers to follow up with. Generic templates get ignored, and she worries that an automated message could state the wrong details about a car. Cox Automotive's VinSolutions CRM, its platform for dealer-consumer communications, is built to address both concerns. According to Anthropic's case study, it uses Claude in Amazon Bedrock to generate personalized emails and texts based on real consumer shopping interests. For accuracy, the system verifies vehicle information against Cox Automotive's proprietary database. The generated message is then presented to the user for validation and acceptance. The case study says these communications drive more engaging dealer-consumer interactions that lead to appointments and sales.